**Q: My MCP server for a Claude connector checks the token audience through Azure App Service Authentication. I put our API app's ID in "Allowed client applications". That covers it, right?**

No, that is a different list. The setting you need is **Allowed token audiences**. When your server validates the audience of a token (the `aud` claim), add two values there so it accepts tokens issued for the API: the API app's Application (client) ID and its `api://` URI.

A third value is needed if the Microsoft Entra app registration issues v1.0 tokens. In that case, add the MCP server URL as well, because `aud` can then be that URL.